**Q: Streaming request started failing with `invalid_request_error` right after I added the browser toolset. Non-toolset requests through the same client are fine. Where do I look?**

Check the beta headers your client attaches. If it sends `fine-grained-tool-streaming-2025-05-14`, that explains the failure: the Claude API rejects this header with an `invalid_request_error` when it's used with a client toolset, either `browser_toolset_20260801` or `computer_toolset_20260801`. Remove it from requests that declare one. Neither toolset needs a beta header of its own.

Streaming itself still works. Each member tool's `input` arrives as one complete `input_json_delta`, so your code receives a call's parameters all at once and won't see them build up in fragments.